The reg-gap-analysis skill in Anthropic's ai-governance-legal plugin (anthropics/claude-for-legal) sets three rules for how Claude handles regulatory text. It should cite the text with pinpoint references. It should flag provisions that are subject to ongoing interpretation, delegated acts or pending rulemaking. And it should verify currency before advising, for which the skill's reason is that the AI regulatory landscape changes quickly.